The `/model` command in Claude Code changes which model a session runs on, and each model keeps its own prompt cache, the stored state that saves reprocessing an unchanged start of a request. Switching mid-conversation therefore makes the next turn prefill (read in as input) the entire conversation again at full price. The same holds for `opusplan`, which changes models each time the user enters or leaves plan mode. `/effort` behaves alike because the effort level is part of what the cache is keyed on, and both commands ask for confirmation when used partway through a conversation.